**Troubleshooting: the time sentence and clock saved less than expected**

**Symptom.** You added the "time matters" sentence and an elapsed-time clock to a Claude Opus 5.5 agent at `medium` effort on the Claude API, and the speedup is modest.

**Is the workload question answering?** Anthropic's measured savings vary by benchmark. On Humanity's Last Exam (HLE), a set of expert-written questions with exact answers, a single agent took only 14% less time at 9% lower cost on the typical question. Its score was 0.9 points lower with the Claude Opus 5 judge, not a clear change, and 1.9 points lower with a Claude Opus 4.6 grader.

**Is the agent set up as a team?** A team here is a lead that can start any number of same-model helpers through a tool. On the DRACO deep research benchmark it was already fast, taking about half a single agent's time on the typical task at 3.3 points lower. The two changes then trimmed 17% of its time and 20% of its cost, for 1.6 points.

**Are you counting on helpers?** The measured Claude Opus 5.5 lead mostly worked alone. Without the changes it started a helper in 5 of 300 DRACO attempts, 13 of 1,479 HLE attempts and 0 of 280 physics attempts.

**Are you comparing with `low` effort?** The clock is the milder lever. A single agent at `medium` with the changes took 1.2 to 3.2 times as long on the typical task as at `low`, while scoring 9.2 points higher on DRACO, 2.5 on HLE and 11.0 on the physics set. If you need more speed and can accept that loss, lower the effort.